**Q: I found `.claude/skills/cookbook-audit/style_guide.md` in the anthropics/claude-cookbooks repo. What is that file for?**

That file is the style guide of the cookbook-audit skill in the anthropics/claude-cookbooks GitHub repository, the collection of code and guides that helps developers build with Claude. It describes how a cookbook notebook should be laid out, in four parts: Introduction, Prerequisites & Setup, Core Cookbook Sections and Conclusion. The Introduction and the Prerequisites & Setup parts each come with a good example, a bad example and a template. The Conclusion part has a good and a bad example, and the Core Cookbook Sections part gives written guidance on teaching each feature or concept.